HTTP 404 Not Found has four possible causes on the Compliance API endpoint `/v1/compliance/apps/sessions/remote/{session_id}/messages`, which serves transcripts of remote (cloud) sessions to Claude Enterprise organizations. The session's status may still be `pending`. The session may have been deleted. No session may exist under the ID in the path. Finally, the session may belong to an organization that your Compliance Access Key has no permission to read. Because a `pending` session and a session in an unreadable organization produce this status too, a 404 alone does not establish that a session is gone.